**If I have Claude scaffold my bootstrap handler with the claude-for-msft-365-install plugin, will it decide how users are matched to their settings?**

It is told not to. The `/claude-for-msft-365-install:bootstrap` command instructs Claude to treat user lookup as your business logic. The handler is the endpoint that returns per-user JSON config to the Claude for Office add-in, and the command has Claude leave a clear marker where the real work goes:

```
// TODO: look up config for oid
```

`oid` is the user's stable object ID from the validated Entra token. Instead of guessing where the data lives, Claude is to ask what your source of truth is, whether DynamoDB, Postgres, a YAML file or whatever else you have.